**When the server cleans up an idle thread's calls**

Certain open calls get closed by the server the next time their thread runs, so a client that reconnects has no reason to answer them. In Claude Managed Agents sessions with async tools (beta), you spot them in two steps. First, pair each idle thread with its latest idle event using `session_thread_id` (Java: `sessionThreadId`; PHP: `sessionThreadID`; C#, Go: `SessionThreadID`). Second, check whether that `session.thread_status_idle` event has `retries_exhausted`, and if it does, drop the thread's calls.